Midway through reviewing a client's revenue model, Ren got sidetracked. After fixing a reconciliation gap, he spent a while on a status column and a chart, and now he only half recalls the other problems raised at the start. His usual remedy is a scratch list of open items that he forgets to update.

With Claude in Excel, context carries through the conversation, so Claude remembers what it flagged earlier. Ren does not have to explain the issues again, and the model does not have to be re-read. A loose reminder in the same sidebar conversation is sufficient:

```
Let's go back to the issues you identified—a missing journal entry and one other I think?
```

Claude picks up the items it found when it first read the workbook, and Ren continues with them.